A contractor writing a remote guitar-lesson app needs a surface on which each student's camera feed can be drawn, and he wonders what kind of window to make and how large.

In the Zoom plugin's Windows Video SDK example (anthropics/knowledge-work-plugins), `VideoCanvasManager::CreateVideoWindow()` uses the simple `L"STATIC"` window class. It calls `CreateWindowExW` with the styles `WS_CHILD | WS_VISIBLE | WS_BORDER`, which give a visible, bordered child of the parent window `m_parentWindow`. The 320x240 size is only a starting value, because the manager's `UpdateLayout()` method sets the real size later.

```cpp
HWND hwnd = CreateWindowExW(
    0,
    L"STATIC",  // Simple static window class
    L"",
    WS_CHILD | WS_VISIBLE | WS_BORDER,
    0, 0, 320, 240,  // Size will be set by UpdateLayout()
    m_parentWindow,
    nullptr,
    GetModuleHandle(nullptr),
    nullptr
);
```

The function returns this handle, and it becomes the render target for one video.